Stopped servers in a Kubernetes deployment of self-hosted Claude Managed Agents come back in one of two ways during a database restore. With autoscaling in use, the ordinary Helm upgrade won't start them, so the dedicated two steps for autoscaled servers are needed to get them running. The deployment command itself covers only the server chart, leaving the sandboxes for later. Change to the old archive's top directory and issue the `helm upgrade` for the `cma-server` release:

```bash
helm upgrade cma-server kubernetes/server/chart --namespace cma-server -f cma-server-values.yaml --wait
```